A deputy general counsel at a medical device maker no longer runs cases herself, but she has to tell the board how the company's disputes look overall. She wonders whether a tool her litigators use has anything for her. The Litigation Counsel Plugin (`litigation-legal`) in Anthropic's anthropics/claude-for-legal repository names her role among its three intended users.

For Associate GCs and Deputy GCs (GC stands for general counsel), the primary use is portfolio oversight and board reporting rollups. In-house litigation counsel use all of it: intake, triage, status, history and briefings. The GC's primary use is a quick status on the portfolio and a deep dive on any one matter. In her department, then, the litigators would use the full range of features, she would draw on the rollups, and her boss could check status or examine a single case.